**To keep billing simple we'd like a single AWS account for all Claude work, staff tools and our product alike. Fine for linking?**

Split them. If your company has both uses, linking in Anthropic's Verification Portal calls for keeping internal use and customer use in separate cloud accounts.

Internal use means assistants, coding help, or data analysis for you or your team. Customer use means a product or service that people outside your business use, even if it's free or end users can't prompt the model. For an AWS account or a Google Cloud project, the portal can ask which one applies. Some access levels work only with **Internal use**, and changing the answer later requires Anthropic support.